**A transient upstream failure during MCP push delivery**

Suppose a Model Context Protocol server is streaming `email.received` events and one fetch from the upstream system fails with a 503. SEP-3415, the Events extension proposal created 2026-10-05, treats this as recoverable: the `events/stream` subscription remains open while the server tries again and picks up delivery. The client is told of the failure, for instance with code `-32603` and message `UpstreamError`, through `notifications/events/error`. The end of a subscription is signalled by a different message, `notifications/events/terminated`, and by no other notification.